Fatima is rolling out team-specific Claude access at a university press. To save time, she thinks of switching all staff to the new permission system today and sorting out the details next week.

That order would cut people off. On a Claude Enterprise plan, members moved to the "Custom" role before setup is complete immediately lose access to all governed features and lose their previous role as well. "Custom" means a member's permissions come from the custom roles assigned to their groups, so those roles and groups have to exist first.

Migration belongs after four things are finished. Fatima creates her custom roles, configures admin permissions and connector permissions if she uses them, creates her groups, and verifies that all members are assigned to groups. Only then does she change roles to "Custom." Exporting a CSV from Organization settings > Members beforehand gives her a reference for restoring access.